"AI Fluency for pK–12 Educators" is a course on Claude Academy made up of 10 lessons. Its outline opens with "How this course was made" and then groups lessons under the headings "Introduction and AI Fluency framework", "How AI works", "Using AI responsibly", "Putting it all together" and "Conclusion and badge". Lessons are labeled with their place in the sequence. "Explore!", for example, is labeled Lesson 4 of 10.